**Planning around the end of a speed option on Opus 4.8**

In early November 2026, Hiro reviewed the setup of his mobile team, which relied on fast mode with Opus 4.8 for quicker responses. A colleague assumed that if the option ever went away, requests would simply run at the usual speed.

That assumption was wrong. The Claude Code 2.1.316 release notes (October 31, 2026) deprecated fast mode for Opus 4.8 as of October 30, 2026, and set its removal for November 30, 2026. They stated that after removal, fast mode requests on Opus 4.8 return an error and do not fall back to standard Opus 4.8.

The stated way to keep the speedup was to migrate to Opus 5.5. Hiro listed every place where his team paired fast mode with Opus 4.8 and moved each one to Opus 5.5 before November 30.